**`org_product_data_deletion_requested`**

`org_product_data_deletion_requested` is an activity type returned by the Claude Compliance API endpoint `GET /v1/compliance/activities`. It records a request to delete a product's data for all members of the organization. The required `product` field says whose data is to be deleted and has two possible values, `"claude_duet"` and `"unspecified"`. An excerpt of such an activity, with the other fields omitted, looks like this:

```json
{
  "type": "org_product_data_deletion_requested",
  "product": "claude_duet"
}
```